**Q: A colleague's Python script sets `max_tokens=1` on Claude Opus 4.5 and gets `stop_reason` of `max_tokens` every time. Is it truncating by mistake?**

A: It's probably deliberate. This Claude Messages API pattern uses a prefill, a final `assistant` message that Claude continues, to get a one-letter answer:

```python
message = anthropic.Anthropic().messages.create(
    model="claude-opus-4-5-20251101",
    max_tokens=1,
    messages=[
        {
            "role": "user",
            "content": "What is Latin for ant? (A) Apoidea, (B) Rhopalocera, (C) Formicidae",
        },
        {"role": "assistant", "content": "The answer is ("},
    ],
)
```

The prefill stops just before the letter, so the letter is what Claude writes first. The returned `text` is only `C`, and `stop_reason` is `max_tokens` because the request ends the response after one token. Raise `max_tokens` for longer answers. Note that Claude Opus 4.5 is deprecated on Anthropic-operated platforms, and models other than Claude 4.5 and earlier reject prefills with a 400 error.